While setting up Claude Code for a newsroom's data project, a reporter saw a few words appear below the prompt: `this model isn't recognized`. The phrase was too brief to act on, and she wanted the complete message.

That text is the short form of a configuration warning. To read the full text of a short-form warning that appeared below the prompt, she runs this command, provided her session has it:

```text
/notifications
```

The list may not cover everything she remembers. If `/notifications` omits a warning that she saw in an earlier session, the next place to look is `/status`. She runs it and reads the **System diagnostics** section.